**Worked example: finding and stopping an agent that outlived a cutover**

A company already using Managed Agents on the Claude API sets up Claude Models on Google Cloud (Anthropic managed), the Anthropic-operated Claude API reached through a Google Cloud project. Two surprises come up in the first week.

*Monday: nothing is there.* An engineer connects with the platform's SDK client and finds none of the company's agents, files, skills or batches. This is expected. Setup produced a new Anthropic organization with no link to the earlier one. Those resources are still in the old organization, and workspaces and Console settings were not copied. A lead adds two items to the cutover list. If the old organization had Zero Data Retention, that arrangement does not extend to the new one. Any beta open only to selected organizations must also be granted to the new organization.

*Thursday: something will not stop.* A colleague builds a test deployment, which runs on a schedule, and starts a long session in the new organization. The colleague then changes teams, and an administrator revokes that person's access. Next morning the session is still working and the deployment has run again. Access was verified only at creation time, so revocation halted neither one.

*The fix.* For the session, the engineer sends a lone `user.interrupt` event, waits until the session is `idle`, and archives it. Deleting would also be allowed at that point. For the deployment, the engineer pauses it. Archiving is the other way to stop it, and one of the two is necessary because scheduled runs never re-check the creator's access.